**Claude Sonnet 5.6: number-only questions**

Claude Sonnet 5.6 might miscalculate on a question that asks for only a number if the accompanying instruction is not placed ahead of the question. In a Claude API request, put the instruction in the user message and position it before the question. The order within that user message is the instruction first and the number-only question second.